Investigators writing a protocol for a Phase 2 or 3 trial that has National Institutes of Health (NIH) funding and runs under an Investigational New Drug (IND) or Investigational Device Exemption (IDE) application to the Food and Drug Administration (FDA) are encouraged to follow a suggested format. Other people developing phase 2 and 3 IND/IDE trials may benefit from the same format. Anthropic's anthropics/healthcare repository includes it as `FDA-Clinical-Protocol-Template.md` in the clinical-trial-protocol skill.